**Q: Pre-launch check for Claude Fable 5.2: what schema complexity numbers should I audit each request against?**

Three published limits apply to structured outputs on Claude Mythos Preview and models numbered 5.5 or lower, which includes Claude Fable 5.2:

| What is counted | Maximum per request |
| --- | --- |
| Tools with `strict: true` | 20 |
| Optional parameters | 24 |
| Parameters with union types | 16 |

Tools without `strict: true` stay outside the 20-tool count. An optional parameter is any parameter missing from `required`, totaled over all strict tool schemas and JSON output schemas. Union-type parameters are those that use `anyOf` or a type array. Additional internal limits apply alongside these three, so staying under all of them is necessary but is not the only constraint.